An interface that wants both a running status line and a readable summary of Claude's reasoning cannot get them from the same Messages API request. Each request yields one or the other. The reason is that the status lines are delivered where the summary would otherwise be, inside every thinking block. Those lines are thinking titles, the beta feature enabled with `display: "titles"`, so choosing them means giving up summaries for that request.